To keep a runner's training spreadsheets alive through a 16-week marathon plan, a coaching app's developer scheduled a small daily message to the agent. In week five the spreadsheets vanished anyway, although the agent's chat with the runner was intact.

Claude Managed Agents (beta) keeps two things on separate clocks. A session's conversation history lasts until you delete the session. The state of its sandbox, the environment that holds the agent's files and installed tools, is preserved for only 30 days after the sandbox is created.

Activity does not extend those 30 days, so the daily message bought no time. After the window closes, the sandbox state is unrecoverable, and a resumed session starts from a fresh sandbox with its history still in place. For a plan this long, have the agent write the spreadsheets to outputs before the window ends.